`add-personalization` is a skill in Variations & Personalization for Etsy, a plugin in the Claude marketplace. It sets up personalization on an Etsy listing, meaning a field that the buyer fills in. That field can be a text field, a dropdown or a photo upload. The skill adds clear instructions, and it can add an extra price, which is optional. It is meant for sellers of items such as custom, engraved or printed goods.